**Worked example: classifying four uses of FFmpeg 7.0.2 under the GNU GPL version 3**

The anthropics/skills repository lists FFmpeg 7.0.2 under the GNU General Public License v3.0. Suppose a developer does four things with it, and each is checked against the license's definitions and preamble.

*The developer runs the program on a computer.* To "propagate" a work is to do anything with it that, without permission, would create direct or secondary liability for copyright infringement. Executing the work on a computer is excepted, so this is not propagation.

*The developer adapts part of a private copy.* To "modify" is to copy from or adapt all or part of a work in a way requiring copyright permission, other than making an exact copy. The result is based on the Program, so it is a "covered work", a term that also includes the unmodified Program. Modifying a private copy is the second exception to propagation.

*Users interact with it over a network and receive no copy.* To "convey" is to propagate in a way that enables other parties to make or receive copies. Mere network interaction without transfer of a copy is not conveying.

*The developer distributes copies for a fee.* Others now receive copies, so this is conveying. Charging is compatible with the preamble, which says free software refers to freedom, not price: the freedom to distribute copies and charge for them, obtain source code, change the software or use pieces in new free programs, and know these things are possible. Gratis or paid, the distributor must pass on the same freedoms, ensure that recipients receive or can get the source code, and show them the terms.